The set of agents picked when risk detection is turned on can be changed later. Suppose an administrator of self-hosted Claude Managed Agents unchecked an agent during setup and now wants its sessions reviewed for risks as well. In the console on the server, the administrator opens **More actions** (⋯) and clicks **Select agents**.